A game studio's staff use a Claude-powered tool to triage bug reports. The studio's organization already has Legacy zero data retention (Legacy ZDR), and the team wants to use a Covered Model, meaning a model that requires data retention, under that arrangement. The application is approved, but the tools lead assumes that a new agreement must be signed first.

On Claude Platform, the data retention exemption fits, and it doesn't depend on accepting the Enterprise Frontier Safeguards (EFS, in beta) terms. Eligible organizations marked **Internal use** receive it whether the company accepts those terms or not.

The lead marks the organization **Internal use** during setup in the Verification Portal, since only employees use the tool. The exemption lets an organization that already has Legacy ZDR use supported Covered Models under it. It doesn't turn Legacy ZDR on, and it excludes organizations with HIPAA readiness turned on.